**An unexpected result for a custom tool call in Managed Agents on Amazon Bedrock**

A client may see a result it never sent appear on the calling thread for one of its pending custom tool calls. That result means the server ended the call early, as can happen when the session is interrupted. The correct response in the beta Managed Agents API has three parts: leave the tool unstarted if it has not begun, halt it if it is in progress, and send no more events for that id. The id in question belongs to the `agent.custom_tool_use` event that announced the call.